**`attachments`: on the result row or in the trace? Hill-climbing eval for a Claude app.**

Both locations are valid, and the direction of the artifact decides which one applies. The report for `/claude-api hillclimb` reads an `attachments` list from two places. An input artifact, something the case consumes, goes on that case's row in `results.jsonl`, the file with one line per case per rep. The full viewer shows it above the first user turn. An output artifact, something the flow produced, goes on the turn that produced it in the trace, the JSON conversation file under `traces/`. The full viewer shows it below that turn. The lite report renders neither kind.